Keeping a problem with one end customer apart from everyone else is possible even though their Claude requests all travel through a single Google Cloud project. Under Enterprise Frontier Safeguards (EFS), in beta on Claude models on Google Cloud (Google managed), the platform attaches a customer-specific ID to each request, not only the first one. A platform with three end customers would send three different IDs, each matching the customer being served. Those IDs belong to user profiles, held one per end customer in the platform's Anthropic organization.